**When an AI experiment needs material you won't share**

A planned experiment with Claude may call for material that your own data-sharing rules exclude. You can catch this at setup by asking Claude to point out any such experiment and to propose an openly available substitute for the material. Claude Academy's AI Fluency for Scientists (beta) includes that request in the same message that has Claude build the "experiments" file, the table tracking a learner's five experiments.